When a mobile app's designer finishes a screen, he spends an afternoon exporting files, uploading them, writing tickets and telling the engineers. He would like one routine for all of it.

Anthropic's "The Complete Guide to Building Skills for Claude" uses a design-to-development handoff as its sample of multi-MCP coordination, the pattern for workflows spanning several services, each reached through its own MCP connection. There are four phases.

Design export uses the Figma MCP to export assets, generate design specifications and create an asset manifest. Asset storage uses the Drive MCP to create a project folder, upload all assets and generate shareable links. Task creation uses the Linear MCP to create development tasks, attach asset links and assign them to the engineering team. Notification uses the Slack MCP to post a handoff summary to #engineering with asset links and task references.